Before quoting a fixed price, a freelance developer named Tomás needs to know how much of a client's shipping project has reference material behind it. The client wants sign-in, printed labels, tracking and a link to other software, all through Voila.

The Voila API plugin from the Claude plugin marketplace includes detailed endpoint documentation, according to its listing, and that documentation spans nine categories:

1. authentication
2. couriers
3. labeling
4. tracking
5. smart shipping
6. pricing and services
7. webhooks
8. utilities
9. third-party integrations

Each item in the client's brief falls under one of these: authentication, labeling, tracking and third-party integrations. Tomás can install the plugin and ask Claude about the operations in each category while he scopes the work, beginning with "Show me how to authenticate with the Voila API".